A bakery owner loves cream backgrounds, serif headlines and a terracotta accent, and writes exactly that in her request. A friend warns her that this look is associated with generated pages and that Claude may steer away from it.

The frontend-design skill (anthropics/claude-plugins-official) does list that combination among five traits of AI-generated design, but its rule favors her. Where a brief pins down a visual direction, Claude is told to follow it exactly: "the brief's own words always win, including when it asks for one of these looks."

The caution applies elsewhere. All five traits are legitimate for some briefs, yet they are defaults rather than choices and show up regardless of subject. Where a brief leaves an axis free, Claude shouldn't spend that freedom on one of them. If she says nothing about layout, identical rounded cards shouldn't fill the gap by default.